**Timeline: a Claude Code configuration from pre-rollout to review**

This sequence arranges observations from Anthropic's May 14, 2026 article on Claude Code in large codebases by when they apply.

**Before broad access.** The rollouts that Anthropic saw spread fastest began with a dedicated infrastructure investment. A small team, or even a single person, connected the tooling so that Claude already matched developer workflows. One company had an entire team focused on managing AI coding tools, and its infrastructure was in place before the rollout began.

**Day one.** At another company, a couple of engineers had built a suite of plugins (installable bundles of skills, hooks and MCP configurations) and MCPs that developers could use immediately. In both companies the first experience was productive rather than frustrating, and adoption spread from there.

**When a new model ships.** Guidance in CLAUDE.md, the context file Claude reads every session, can turn against the team. Anthropic warns that instructions covering an older weakness may become unnecessary or actively constraining. Its example is a rule that every refactor be broken into single-file changes, which may have helped an earlier model but would block the coordinated cross-file edits that a newer one handles well.

**When Claude Code's tooling improves.** Skills and hooks that compensated for a limitation, in the model's reasoning or in the tooling, become overhead once the limitation disappears. A hook (a script run at a key moment) that intercepted file writes to enforce `p4 edit` in a Perforce codebase became redundant after Claude Code added native Perforce mode.

**Every three to six months.** Anthropic tells teams to expect a meaningful configuration review at this interval. It also advises a review whenever performance seems to have plateaued after major model releases.